**Does the January 2027 admin-management feature work for every Claude Console organization?**

Not for every one. On January 7, 2027, the Admin API gained the ability to manage admins, and the change applied to most Claude Console organizations. "Most" is the important word: some organizations were left outside it, so confirm that yours is covered before you build tooling on the capability. A second change landed on the same date and is worth reading alongside this one: by default, API keys could no longer perform sensitive actions, such as inviting members, in a Claude Console organization.